**Worked example: intake for `novacorp-fto`**

Suppose a private practitioner uses the ip-legal plugin from Anthropic's claude-for-legal repository and opens a patent freedom-to-operate (FTO) matter:

```
/ip-legal:matter-workspace new novacorp-fto
```

The plugin's matter-workspace skill has Claude run an intake interview of seven items.

**Client.** The practitioner names the party represented.

**Counterparty.** This is the other side, and there may be more than one. For a watch-triggered matter the entry may be "unknown third-party infringer".

**Matter type.** The choices are trademark clearance, trademark enforcement, DMCA, patent FTO, patent infringement, IP clause review, OSS compliance, portfolio maintenance, and other. Here the practitioner picks patent FTO.

**Confidentiality level.** Three levels are offered: standard, heightened and clean-team. Heightened prompts extra care in cross-matter settings. Clean-team is common in patent FTO work, which is the type of this matter.

**Key facts.** In 2–5 sentences the practitioner says what the matter is about, who the stakeholders are and what is at stake.

**Matter-specific overrides.** These are departures from the practice posture. One of the skill's own examples is "inventor unavailable — don't surface for interview".

**Related matters.** Any connected matters are listed by slug, their short name.

With the answers gathered, the skill directs Claude to write `matters/novacorp-fto/matter.md` from the template, to put a single "Opened" entry in `history.md`, and to create `notes.md` as an empty file. The new matter does not become active by this step, because the skill tells Claude not to auto-switch. Claude is to ask whether the practitioner wants to switch now, which would be done with `/ip-legal:matter-workspace switch novacorp-fto`.